**"Managed configuration is invalid; local settings are disabled until it is fixed"**

Claude Desktop writes this message to its diagnostic report or to `main.log` when it has detected a managed profile but could not read any of the values in it. On a Claude for Government deployment, the administrator should correct the profile and redeploy it. The diagnostic report lists what the app could not parse. To produce one, choose **Help**, then **Troubleshooting**, then **Generate Diagnostic Report**, and click **Export to file**.